# Memo to a new teammate: spending less on thinking in our Go services

Welcome aboard. You asked how to cut the cost of thinking, the reasoning Claude does before it replies, in code that uses the Anthropic Go SDK.

Our requests start from this shape:

```go
adaptive := anthropic.ThinkingConfigAdaptiveParam{Display: anthropic.ThinkingConfigAdaptiveDisplaySummarized}
params := anthropic.MessageNewParams{
    Model:     "claude-opus-5-6",
    MaxTokens: 16000,
    Thinking:  anthropic.ThinkingConfigParamUnion{OfAdaptive: &adaptive},
    Messages: []anthropic.MessageParam{
        anthropic.NewUserMessage(anthropic.NewTextBlock("Suggest a title for this release.")),
    },
}
resp, err := client.Messages.New(context.Background(), params)
```

This is adaptive thinking, recommended for Claude 4.6+ models. The model works out dynamically when to think and at what length. Our lever is the `effort` parameter, which trades cost against quality and appears in Go as `Effort` under `OutputConfig`.

You will come across an off switch too:

```go
anthropic.ThinkingConfigParamUnion{OfDisabled: &anthropic.ThinkingConfigDisabledParam{}}
```

Check the model before using it.

- **Claude Opus 5.6, Claude Sonnet 5.6, Claude Opus 5.5:** the switch never works. Any effort level plus `OfDisabled` ends in a 400, so placing it in the request above would break the call. Reduce `Effort` when you want these models to think less.
- **Claude Opus 5:** the switch works on a condition. Effort has to be `high` or something lower. A request that asks for `xhigh` or `max` while also disabling thinking is rejected with a 400.

For a lightweight endpoint on `claude-opus-5-6`, keep the adaptive configuration and bring `Effort` down. If an endpoint still runs Claude Opus 5 with `OfDisabled`, confirm its effort level before raising it, and remove the switch when the endpoint moves to Claude Opus 5.5 or Claude Opus 5.6.